After years of handouts whose headings came off the copier as solid dark rectangles, a fourth-grade teacher wonders whether worksheets made with Claude will have the same trouble, and whether the print will be big enough for her class.

The `k12-lesson-differentiation` skill, one of the agent skills included with Claude for Teachers, has instructions on both points for its printable pages. Claude is told to set titles and table headers in dark text and never as white text on a filled bar, because a filled bar photocopies as a black block. Body text is at least 12 point. A label on a writing space, the room left for a student's answer, is the same size as the question it answers, so it doesn't shrink into small print beside the prompt.